# Decision guide: which Claude for Nonprofits options apply to your organization?

These conditions reflect what Anthropic described on October 26, 2026, when it released the Claude for Nonprofits plugin, a set of skills and connectors for nonprofits.

**If your staff is very small:** the Team plan minimum was lowered in the preceding year to organizations with as few as two people. Small accounts are typical. Anthropic said more than 25,000 nonprofits used Claude, more than 75% of them with fewer than 10 seats, and it expected the plugin release to have its biggest impact on these small, local organizations.

**If you are a verified nonprofit in a low- or middle-income country:** a discount of about 90% brings standard Team seats to $3 per user per month. Anthropic launched it in September 2026 during the United Nations General Assembly.

**If you are comparing nonprofit and standard plans:** nonprofit plans offer the same models as standard Team and Enterprise plans, and Claude Code is included at no additional cost.

**If you are already on Team or Enterprise:** the plugin installs automatically with no added charge. Anthropic advises first asking Claude to map where your information is kept, because the other skills depend on that map.

**If you are a US nonprofit short on AI skills:** look at Claude Corps, which is placing 1,000 early-career fellows in at least 400 US nonprofits, food banks, art museums, and veteran support organizations among them. For shorter projects, Anthropic was planning a Taproot partnership that would match nonprofits with experienced pro bono consultants.